**Q: I've always designed my agents around a 200K ceiling, because Claude just stops there. Still true?**

That ceiling belongs to earlier models. The Claude Cookbook context engineering notebook (March 20, 2026) marks 200,000 tokens as the point where earlier models cap out and an agent run would hard-stop. Claude Sonnet 4.6 and Claude Opus 4.6 provide a 1M-token context window, so the same run can continue past 200K.

The notebook's Python plots of context size per turn draw the old limit as a reference line, labeled "200K: earlier models stop here":

```python
ax.axhline(y=200_000, color="gray", linestyle="--", alpha=0.5, linewidth=1)
```

Its baseline research agent crossed that line, reached 335,279 tokens and still completed on the 1M window. If you run an earlier model, keep planning for the 200K limit.